**Writing unit tests for a request builder. I need one assertion for "field is present" and another for "field is null". Helpers?**

The Anthropic Go SDK's `param` package covers both. `param.IsOmitted(any)` confirms the presence of any field tagged `omitzero`. That includes the `Of`-prefixed variant fields of a request union, so you can use it to check which variant was set. `param.IsNull` returns true when a field was set to JSON `null`, either through `param.Null[T]()` for a `param.Opt[T]` field or through `param.NullStruct[T]()` for a struct. With an illustrative request struct `p`:

```go
p.Name = param.Null[string]()
p.Point = param.NullStruct[Point]()

param.IsNull(p.Name)  // true
param.IsNull(p.Point) // true
```